The consequential-action gate in the update mode of the entity-compliance skill (corporate-legal plugin, `anthropics/claude-for-legal`) applies before Claude directs or confirms a filing. Claude is told to read `## Who's using this` in `~/.claude/plugins/config/claude-for-legal/corporate-legal/CLAUDE.md`. If the role there is Non-lawyer, Claude asks whether the filing has been reviewed with an attorney or a qualified registered agent. No new `last_filed` date is recorded past the gate without an explicit yes. Tracker reads, deadline reports and "what's due soon" output do not require the gate.